**Schema keywords allowed in `response_format` on the OpenAI SDK compatibility layer**

A `response_format` schema sent through the Claude API's OpenAI SDK compatibility layer can't contain a keyword that isn't part of JSON Schema, except on Claude 5.5 and earlier models. A custom keyword such as `x-order` returns a 400 error. The exception is `nullable`, which the layer accepts on strings, numbers, booleans, arrays and enums. That keyword still returns a 400 error on objects, next to `anyOf`, `allOf` or `$ref`, and inside `allOf`.